**Renaming a team in Organization settings (Claude Team and Enterprise plans)**

Organization settings > Organization is the page where an Owner changes the team name on a Claude Team or Enterprise plan. The current team name appears there with an "Update" control under it. The Owner clicks "Update," types the new name and clicks "Save." Owner is the role that carries out this change.